# The `telemetry` mod in Claude Code

A mod is a Claude Code plugin whose behaviour lives in a hooks module: one `register(on, options)` entry that hooks the engine's events as functions `($, e, next)`. The `telemetry` mod, built into Claude Code, uses this mechanism to provide plugin analytics as a plugin.

Its hooks on two events, `telemetry.log` and `telemetry.mark`, are the implementation of those events. They are built over the nouns (the named interfaces on `$`) that the mod's `engine.create` step is handed. Some engines have no `$.telemetry` of their own, and on those the same step adds the noun, so the calls exist there as well.

Above the two hooks sits a gate. The host stamps each call with the plugin that raised it, available as `next.origin`, and the gate reads three fields from that stamp: `tier`, `isOfficial` and `pluginId`. Plugins built into Claude Code are served, as are installed plugins that the host holds as official, such as those from an official marketplace. A row or a mark from any other plugin, whether a person installed it or an administrator listed it, is refused with a reason.

The destination matters too. An entry says where it goes with `to`. The default, `anthropic`, belongs to this mod. An entry for `collector`, the telemetry collector an operator configured, is passed on beneath untouched, whoever the caller is. The `to` field never becomes part of a row.

Two files hold the mod. `hooks/register.ts` is the module. `types/index.d.ts` is the noun's contract: the single declaration of `$.telemetry` that is read by this mod's hooks, by a mod calling the noun and by a test answering it.